Amazon Bedrock is the Claude Code deployment option that is best for AWS-native deployments. Usage is billed pay-as-you-go (PAYG) through AWS, and multiple AWS regions are available. Claude Code authenticates with an API key or with AWS credentials. Costs are tracked in AWS Cost Explorer, and the enterprise features are IAM (identity and access management) policies and CloudTrail.